`organization_id` does not have one format across Anthropic's Compliance API. At the top level of the effective organization settings response it is a bare UUID, for example `91012d09-e48b-438e-a489-1bebfd8fa6f9`, equal to the `uuid` field in the organizations list. On Activity Feed, chat and project records, the field of the same name uses the `org_`-prefixed form. Join settings to the organizations list on `uuid`, and do not expect a direct string match with those other records.